**Q: Do I have to send a version header when listing federation rules with the Claude API? My script omits it.**

You don't have to. For List Federation Rules (`GET /v1/organizations/federation_rules`), `anthropic-version` is an optional header that takes a string. If you'd like to include it, add it to the curl command like this:

```bash
-H 'anthropic-version: 2026-10-21'
```

The part that isn't optional is authentication. The request needs an OAuth access token with the `org:admin` scope, obtained from `ant auth login --scope org:admin` or a workload identity federation rule, and an Admin API key won't be accepted.